A developer at a tutoring company has been asked to let students join their live lessons from inside the company's website instead of leaving for a separate app. The lessons already run on Zoom, and she wants Claude's help planning the work.

The partner-built Zoom plugin for Claude, kept in the GitHub repository anthropics/knowledge-work-plugins, has a slash workflow for this job: `/build-zoom-meeting-app`. It is implemented as a skill named `build-zoom-meeting-app`, and its purpose is to build or embed a Zoom meeting flow.

The skill fits four kinds of task: implementing Meeting SDK joins, embedding meetings in web or mobile products, building meeting lifecycle flows, and deciding between Zoom's Meeting SDK and its Video SDK. A website embed for lessons falls under the second, so with the plugin installed she would invoke:

```
/build-zoom-meeting-app
```